An organization that has configured custom data retention settings should know that they do not carry over to Claude's PowerPoint add-in. Backend deletion of inputs and outputs happens within 30 days of when they were received or generated, with exceptions described in the article "How long do you store my organization's data?" A cache keeps data for a number of hours past deletion, which lets users reach context in presentations they recently closed. This is the data handling of Claude for PowerPoint.